**Where can I learn RAG with Claude? Is the Academy material embeddings-only?**

Claude Academy teaches it in the "RAG and Agentic Search" module of the course "Building with the Claude API", and embeddings are only one piece. The module first introduces Retrieval Augmented Generation (RAG), then has lessons on text chunking strategies and text embeddings. Next it lays out the full RAG flow and follows with a lesson on implementing that flow. BM25 lexical search has its own lesson, and the final one presents a multi-index RAG pipeline. This module sits between "Tool use with Claude" and "Features of Claude", and no quiz is listed for it.